**Q: Odd one. I ran `@Claude connect` for Claude Tag and did get a pairing code, but there's a footnote underneath saying the install "is out of date." How do I get rid of that?**

That can happen: Claude's reply sometimes issues the pairing code anyway and adds the footnote, instead of withholding the code. The footnote clears with the same reinstall that fixes the blocking version of the message. A Slack workspace admin opens Claude for Slack (https://claude.com/claude-for-slack), clicks **Add to Slack**, and approves the consent screen, which lists each permission being added. The admin shouldn't uninstall first, since the reinstall goes over the existing Claude app and keeps your settings. Then run `@Claude connect` again.